**Card declines on Claude purchases: common factors**

A card decline on a Claude purchase from Anthropic can stem from several common factors:

- The billing location is not supported.
- The billing address differs from the one the bank has on file.
- 3D Secure (3DS) verification, an authentication step required on some transactions, was not completed.
- The payment method is one that Anthropic does not accept.
- The payment method lacks sufficient funds.
- A temporary technical issue or network disruption occurred.

Anthropic does not get detailed decline reasons from issuing banks, so these are possibilities to check.